Recording a bill, an expense, a payment, a deposit, a transfer or a journal entry is transaction work that can be done from Claude. The same goes for setting up recurring invoices and for creating, updating, sending, duplicating or scheduling invoices and estimates. All of these actions belong to the Intuit QuickBooks Plugin, which brings QuickBooks Online bookkeeping into Claude.